Anthropic's keep-alive measurement of August 23, 2026 covered Claude Sonnet 5 and Claude Opus 5. It compared the 1-hour prompt cache with `max_tokens: 1` requests that refresh the 5-minute cache during pauses. Claude Sonnet 5 saved 7.7% with 5% of turns paused and came out about even with 10% paused. Claude Opus 5 showed no measurable difference at either share. With a pause of 6 minutes or more ahead of every turn, keep-alives cost more on both models, so the 1-hour duration is the setting to use for these two.